The backend of a property-management app starts a Claude Platform agent whenever a tenant files a repair request. Its developer copies identifiers by hand into the app's settings, and they go stale when the infrastructure changes. The agent is defined with the Anthropic Terraform provider (`anthropics/anthropic`).

Terraform outputs can replace the copying. Sessions aren't resources in the provider, so the app creates each session itself, and the configuration outputs the values for that request.

A session needs two values:

- the agent's `id`
- the `environment_id`

It can also name three optional ones:

- the agent's `version`
- the `vault_ids`
- any memory stores to mount, given as `resources`

Output the two required values plus whichever optional ones the app uses. The backend then takes them from the Terraform outputs when it starts a session.